Two versions of a Claude-powered meeting-notes app are hard to separate from the starting point because the score ranges are wide. The developer has begun copying a version's folder under a new round number just to run it again.

The copy is unnecessary in the Claude API skill's hill-climbing workflow (`/claude-api hillclimb`), where each variant's eval rows live in a `results.jsonl` file. To tighten a variant's interval, append more reps (repeated runs of the cases) to that file. Add reps to the baseline's `results.jsonl` as well, so the comparison stays fair.

Then rebuild the report by running `shared/evals/report/build-report.mjs`, or `build-report-lite.mjs` when the full builder is absent, on `.claude/hillclimb/<flow>/` with `node` or `bun`, after the runner has exited. The report recomputes from whatever rows are present, so no new round directory is needed.